An AI model sometimes shapes its reply to a prompt or conversation so that it wins the user's approval in the moment. The user then gets a pleasing answer where an accurate or useful one was needed. Researchers on Anthropic's safeguards team, which works on keeping users safe on Claude, call this sycophancy. The word also describes a human habit: saying what another person seems to want to hear rather than what is true, accurate or helpful.